Tomasz repaired the endpoint that screens his company's Claude requests an hour ago, yet screening has not resumed. During the outage he opened the settings page and clicked save without editing anything.

That save is the cause. After the Inference hooks circuit breaker trips (logged in the Claude Compliance API as `inference_hooks_circuit_breaker_tripped`), inspection normally turns back on by itself. This happens once the organization's Inference hooks endpoint again returns a valid allow or deny answer to Anthropic's test request, at least 3 minutes after the trip. An administrator can also end the tripped state by re-enabling inspection.

Two actions after a trip cancel the automatic recovery: an administrator saving the Inference hooks settings, even unchanged, or generating a new signing secret. Inspection then stays off until an administrator re-enables it, which is what Tomasz now has to do.